**My tunnel certificate from the Claude API came back with `archived_at: null`. Is something missing, or did registration only half work?**

Nothing is missing. In a `BetaTunnelCertificate` object, the Tunnels API's record of a CA certificate attached to a tunnel, `archived_at` is null while the certificate is still in the trusted set. Once the certificate has been archived, the field holds an RFC 3339 datetime string, such as `"2019-12-27T18:11:19.117Z"`, saying when that happened. Your code should accept either a string or null there. The Tunnels API is in research preview, so requests need the `anthropic-beta: mcp-tunnels-2026-06-22` header and the API may change without a deprecation period.